**Getting auto mode to honor a trusted skill hook**

You trust a hook that ships in a skill, command, or subagent, and you want Claude Code to respect its approvals in auto mode, which from v2.1.345 ignores `"allow"` from such `PreToolUse` and `PermissionRequest` hooks. Weigh two consequences first. Once relocated, the hook is no longer tied to its skill, command, or subagent being active, so every matching call triggers it. Calls it approves can also bypass auto mode's reviewing classifier. If you accept both, relocate the hook into a settings file; when your organization blocks your own hooks, an administrator has to put it in managed settings.